The LinkSquares plugin for Claude, which handles contract lifecycle management and contract intelligence, provides 14 tools. Its Claude marketplace listing names them in alphabetical order:

- `create_agreement`
- `download_agreement`
- `get_full_document_text`
- `legal_request_action`
- `legal_request_comment`
- `list_contract_templates`
- `list_legal_requests`
- `list_uploaded_files`
- `render_file_upload_widget`
- `search_documents_public`
- `search_results_public`
- `show_legal_request`
- `start_contract_template`
- `update_form_field`

The list opens with `create_agreement` and closes with `update_form_field`.